**Moving from the sample server to real MCP servers**

Real upstream servers can take the sample's place in the proxy's route map, or sit next to it, in a Docker Compose deployment of Claude Platform MCP tunnels (research preview). If you keep the sample entry, its target `http://hello-mcp:9000` needs a `hello-mcp` service added to `docker-compose.yaml`. That service uses `python:3.13-slim` and runs `pip install --quiet mcp && python hello_server.py`. The entry in `config/mcp-proxy.yaml` that points to it is the `echo` route:

```yaml
routes:
  echo: http://hello-mcp:9000
```